**Q: I'm joining a housing clinic and haven't studied landlord-tenant law yet. Will the legal-clinic onboarding teach me the law itself?**

It won't. `/ramp`, the student onboarding skill in the legal-clinic plugin from Anthropic's claude-for-legal repository, does not teach substantive law. What it offers is practice-area orientation, not a doctrinal course. You learn what your clinic handles and what it doesn't, how cases are managed, and how to use the plugin's commands. A housing clinic's practice exercise might involve a fake client facing eviction and a habitability defense, but the exercise is there so you can try the tools in a low-stakes setting. The doctrine has to come from somewhere else.